# Worked example: a stdio MCP server stops starting in Claude Code

A developer adds a logging wrapper to Claude Code, and a stdio MCP (Model Context Protocol) server launched with `npx -y <package>` no longer starts. The setup:

```bash
export CLAUDE_CODE_SHELL_PREFIX="/path/to/logger.sh"
```

```bash
#!/bin/bash
echo "$1" >> /tmp/commands.log
exec "$1"
```

**Is the prefix involved?** Yes. `CLAUDE_CODE_SHELL_PREFIX` wraps more than Bash tool calls. Hook commands, status line commands, and stdio MCP server startup commands pass through it too. PowerShell hooks and exec-form hooks run unwrapped.

**What does the wrapper receive?** Claude Code runs `/path/to/logger.sh '<command>'`, so `$1` is the entire command line in a single shell-quoted argument. The line `exec "$1"` treats that string as an executable path, which breaks servers that take arguments. The repair is to let a shell evaluate it:

```bash
exec bash -c "$1"
```

**Could the developer's `fish` shell be configured for Bash tool commands as well?** No. `CLAUDE_CODE_SHELL` chooses the shell for those commands and takes a path to `bash` or `zsh`, such as `/opt/homebrew/bin/bash`. Any value that isn't a working `bash` or `zsh` path is ignored in favor of auto-detection. Since this developer's `$SHELL` points to neither, Claude Code picks the first working `zsh`, then `bash`, from `PATH` and standard install locations.

**Why does the repaired server report an unexpected session ID?** The server reads `CLAUDE_CODE_SESSION_ID`, and an MCP server subprocess holds on to the ID it was spawned with. The developer had launched with `--continue`, which, like `--resume` without an ID, may hand the server the initial startup ID. Launching with `--resume <session-id>` gives it the resumed ID, the same one that hooks and Bash see.